**The `include_archived` query parameter**

`include_archived` is an optional boolean query parameter of List Service Accounts, the beta Claude API endpoint `GET /v1/organizations/service_accounts`. Its default is false, so archived service accounts are left out of the results. Setting it to true adds them. In the call below, `$ANTHROPIC_API_KEY` must hold an `org:admin` OAuth access token, because Admin API keys are not accepted.

```bash
curl "https://api.anthropic.com/v1/organizations/service_accounts?include_archived=true" \
    -H 'anthropic-version: 2026-10-21' \
    -H "Authorization: Bearer $ANTHROPIC_API_KEY"
```